The treasurer of a nonprofit has to approve any new software spending. Her technical volunteer wants a tool for managing the organization's cloud discounts, and she asks which parts cost money and when.

For Archera, a platform for cloud commitments on AWS, Azure and Google Cloud, the company states that five things are free forever: visibility, forecasting, planning, automation and native commitment management.

The charge falls on one product. Archera says it takes a premium only on Guaranteed Commitments, which are standard cloud commitments that Archera stands behind, with terms as short as 30 days. Two conditions apply: the customer must have chosen to buy them, and the premium is charged only while they are saving the customer money. The treasurer can later review premiums and invoices through the Archera connector in the Claude marketplace.